**Q: Is there a cheat sheet inside the MCP Inspector TUI? Also, I hit Esc to quit and it didn't quit.**

Press `?` for the built-in help. Whenever no dialog is open, `?` shows the MCP Inspector TUI's full keybinding reference, including keys that belong to the active tab, and pressing it again hides the help.

As for quitting, both `Esc` and `Ctrl+C` exit the TUI, but `Esc` closes an open dialog first. You most likely had a dialog on screen, so that keypress went to the dialog rather than the program. Once no dialog is open, `Esc` exits. An open dialog also explains why `?` might appear to do nothing, since the reference is available only with dialogs closed.